**Q:** Settle an argument for us. My coworker wants four equally prominent buttons in our newsletter, and I say there should be one main ask. I believe Anthropic's marketing plugin backs me. True?

**A:** True. The `content-creation` skill in the marketing plugin of Anthropic's knowledge-work-plugins repository recommends one primary call to action (CTA) per page or email. Its stated reason is that too many choices reduce conversions. The skill's email guidance repeats the point: the newsletter template asks for one clear action per email, and the email best practices say to make that primary CTA visually distinct.